**Lab session: watch two Claude calls join one conversation in a trace**

This lab uses the Anthropic Python SDK and prints OpenTelemetry spans to the terminal. Install both packages with `pip install --upgrade anthropic` and `pip install opentelemetry-sdk`.

*Part 1: print spans.* Build a tracer provider, which creates spans and passes them to an exporter, attach a console exporter through a span processor, and register the provider ahead of any client use.

```python
from anthropic import Anthropic
from opentelemetry import trace
from opentelemetry.sdk.trace import TracerProvider
from opentelemetry.sdk.trace.export import ConsoleSpanExporter, SimpleSpanProcessor

provider = TracerProvider()
provider.add_span_processor(SimpleSpanProcessor(ConsoleSpanExporter()))
trace.set_tracer_provider(provider)

client = Anthropic(open_telemetry={"traces": {"content_mode": "content"}})
```

*Part 2: tag the calls.* Make a copy of the client that carries a conversation ID. Because `with_options()` swaps out the whole `open_telemetry` option rather than merging, spread `client.open_telemetry` first so that the content mode survives.

```python
chat = client.with_options(
    open_telemetry={**client.open_telemetry, "conversation_id": "conv_42"}
)

for question in ["What is a haiku?", "What is a sonnet?"]:
    chat.messages.create(
        model="claude-opus-5-6",
        max_tokens=1024,
        messages=[{"role": "user", "content": question}],
    )
```

*What to look for.* Each call produces one span named `anthropic.messages.create`. Both spans show `conv_42` under `gen_ai.conversation.id`, which links them. The ID would be exported in `metadata_only` mode too, so use values free of secrets and personal data.

*Part 3: leave the terminal.* The console exporter is a way to see spans before an observability platform is connected. Once you have one, substitute an OTLP exporter that points to it and the spans go there.